**Can a downloaded file be attached to a browser result as its own block type?**

Not as a separate kind of block. When Claude's click downloads a CSV through the browser use tool on the Claude API, your application reports the event as a `state_changes` entry, such as `download_completed`, within the block that tracks browser state. Introducing a content block of some other type into a member's `tool_result` gets the request rejected with `invalid_request_error` before Claude runs. Whatever a browser member returns has to fit one of three accepted types: `text`, `image`, or `browser_state`.